**Get Bundle Repositories omits personal accounts and some Enterprise hosts**

Get Bundle Repositories doesn't list a Bundle's access to a personal account's repositories. It also skips access through a GitHub Enterprise host that uses a port other than 443 or is set up twice. Either kind can be write access. Clearing both the write access list and the read-only list through the Claude Tag API (beta, Claude Enterprise organizations only) doesn't remove it, so change it in claude.ai.